A code review assistant is the main example in the Claude Cookbook notebook on memory with Claude Sonnet 4.6, because it exercises two features at once. The memory tool (`memory_20250818`) handles pattern learning: the assistant learns debugging patterns from past reviews, recognizes similar bugs in future sessions, and builds code quality knowledge specific to a team. Context editing, which automatically manages context, handles long reviews. For GitHub pull request reviews, the assistant can be integrated with claude-code-action.